As volunteer secretary of a community choir, Lucille wants help writing a cheerful reminder about the spring concert. Her first idea is to paste the whole membership spreadsheet, with names, phone numbers and home addresses, into Claude Free so that it can "see who everyone is."

Anthropic's guidance points the other way. Among the privacy safeguards it describes for consumer products such as Claude Free, Pro and Max, Anthropic encourages users not to use its products and services to process personal data. Lucille's reminder doesn't depend on the spreadsheet anyway. She can give Claude the concert date, the venue and the tone she wants, ask for a template with a blank where each name goes, and fill in the members' details herself afterwards. That gets the letter written while following Anthropic's encouragement to keep personal data out of the task.